The first lines of the agent's reply keep going missing in a recipe-planning app. The developer's code sends the user's request to a Claude Managed Agents session and only afterwards starts listening for what comes back. The order is the cause: a session's event stream delivers only events that occur after it opens, so anything emitted between the send and the open never arrives on that stream.

The fix is the stream-first pattern. In the TypeScript SDK, where these calls sit under `client.beta`, open the stream, then send the `user.message` while the stream is live:

```typescript
const stream = await client.beta.sessions.events.stream(session.id);
await client.beta.sessions.events.send(session.id, {
  events: [{ type: "user.message", content: [{ type: "text", text: "Plan five dinners" }] }],
});

for await (const event of stream) {
  console.log(event.type);
}
```